**Non-promptable eligibility varies by service and platform**

Non-promptable offerings, in which your product reliably limits the instructions to Claude, the output, or both, have no single eligibility rule. Who has to be eligible depends on what you offer and where. For Enterprise Frontier Safeguards (EFS) on a cloud platform, a category that includes Claude Platform on AWS, start with the requirements for each kind of offering. For zero data retention (ZDR), which is offered on certain models, ask your account team how the eligibility check applies.